**I pair each web search call with its result by grabbing the next block in `content`. It usually works, so is that safe?**

Match on IDs instead. On the Claude API, a server tool call arrives as a `server_tool_use` block whose `id` starts with `srvtoolu_`, a prefix that separates it from client tool calls. Its result block, `web_search_tool_result` for web search, points back to that `id` through `tool_use_id`.

The result does follow the call within the same assistant turn, which explains your success so far. The approach breaks when Claude calls one of your client tools at the same moment: the response then contains the `server_tool_use` block with no result and ends with `stop_reason: "tool_use"`. The result arrives in the following response.